Following a colleague's notes, an event planner named Dev looks for a "Cowork" option in Claude's message box and can't find it. The "Chat" option is missing too, and he wonders whether his app is broken.

Nothing is broken. A message box that no longer shows "Chat" and "Cowork" options means Dev has the new Claude experience, which combines chat and Claude Cowork. It is rolling out to Pro, Max, and Ultra plans. On Team plans, where it is in beta, and on Enterprise plans, it is available where Chat and Cowork unified is turned on. Because of the change, some steps for setting up computer use, the beta feature that lets Claude click and type on the screen, may look different from his colleague's notes. The Help Center article "Claude Cowork and chat are one Claude" explains the combined experience.